**My understanding is that only the valuation and report assembly tasks in the initiating-coverage skill point to extra files beyond their main reference file. Correct?**

That's right. In the initiating-coverage skill from Anthropic's financial-services repository, two of the five tasks list supplementary files. Task 3 (valuation), whose main file is `references/task3-valuation.md`, also points to `references/valuation-methodologies.md` for a deep dive on DCF and comps (comparable companies analysis). Task 5 (report assembly), whose main file is `references/task5-report-assembly.md`, points to two assets: `assets/report-template.md` for the report's structure and `assets/quality-checklist.md` for quality checks. Tasks 1, 2 and 4 (company research, financial modeling and chart generation) each list a single reference file.